The Supplemental Anthropic Interviewer Privacy Policy is the privacy policy that applies when a person participates in Anthropic research studies, surveys, or interviews. Anthropic Interviewer is one example of such an activity. The policy explains which personal data Anthropic collects from participants, how that data is used and disclosed, and which legal bases support each processing purpose.